# Worked example: onboarding a customer who applies directly for EFS

A software platform offers Claude with Enterprise Frontier Safeguards (EFS), and Anthropic has told it that its customers apply directly. The direct-application flow therefore stands in for the usual eligibility check, profile marking and approval wait. The platform had accepted the zero data retention (ZDR) terms earlier, but it still accepted the EFS terms during organization setup, as required.

A logistics company signs up and has no user profile. The platform's backend is written in Go, so it creates the profile with `AccessType` set to `application`. The same field is `access_type` in the API, `accessType` in Java and PHP, `AccessType` in C#, and `--access-type` in the CLI. The company doesn't serve Claude to customers of its own, so one profile is enough. A company that did would need two.

The company applies, and a scheduled job retrieves its profile to read three feature statuses: `storage`, `cmek` and `human_review_exemption`. When they haven't changed, the platform asks the company directly, since a decline might not appear in the response. Anthropic then approves the company, the company accepts the EFS terms in the Verification Portal, and all three statuses turn `active`.

The platform next sets up the company's bucket and key and begins sending requests with the user profile ID. The scheduled job keeps running, since EFS is usable for the company only while those features remain `active`. To end EFS later, the platform would move the traffic.